A fine-grained personal access token is the recommended kind of GitHub token for Claude Managed Agents (beta). It goes in the `authorization_token` field of a `github_repository` session resource, where it is used to clone the repository and push to it. Restrict it to the minimum permissions the agent's actions require, and do not use a token that has broad access to your GitHub account.